**Q: I'm new to Claude Code and confused. If I pick a permission mode, does that also limit which files and systems a command can touch?**

Those are two separate controls. A permission mode, such as Manual (`default`), `plan`, or `auto`, decides whether Claude stops and asks you before it takes an action. The Bash sandbox and any outer isolation boundary decide what that action can reach once it is running. One control governs approval and the other governs reach, so a Claude Code setup pairs them. Manual mode needs no isolation, for example, while a fully unattended run with `--dangerously-skip-permissions` requires a container, a VM, or the sandbox runtime. Choose the mode for how much you want to be asked, and choose the isolation for how far a running action may go.